Whenever Claude Code fails to come up in VS Code, Helen, a technical writer, closes the whole editor and reopens it. She wants a quicker way to give it another go.

The Claude Code VS Code extension has a simpler retry for the startup timeout, the error raised when the Claude Code process it launched doesn't report ready in time and gets stopped. In a conversation, where the error starts with `Claude Code didn’t finish starting in time` (`Claude Code did not finish starting` in extension v2.1.304 through v2.1.335), Helen only needs to send a message. The exception is sign-in. If the timeout appears while she is signing in, where it reads `Subprocess initialization did not complete within` plus the limit, she selects the sign-in method again instead. When the retry also fails, **Claude Code: Show Logs** in the Command Palette shows how far startup progressed.